A contracts administrator reads the first negotiation brief that Claude Cowork wrote for him. It is laid out differently from the briefs his director likes, and he cannot tell which statements he should double-check before forwarding it.

Two habits improve a Cowork draft, one for each problem. For the format, he drops an example he likes into the working folder, such as a past brief his director approved, and Claude Cowork matches its structure and voice. For the review, he adds a short instruction to the prompt:

```
flag anything you're not confident about
```

With the uncertain points marked, he knows where to look first when he reviews the draft. Neither step needs a special setting: one is a file placed in the folder, and the other is a line appended to the request.